A subtitle-translation service sends some jobs through the Claude API and others through Claude Models on Google Cloud (Anthropic managed), using different models for different jobs. Its developer hashes each prompt by hand to guess why cached text stops being reused.

Cache diagnostics replaces that hashing. It compares a request with the previous one and reports where the prompt diverged. The Messages API offers it for all models on both of those platforms. To turn it on, add a `diagnostics` object to the `/v1/messages` request on every turn. Send a null `previous_message_id` first, then the prior response's `id`. An opening turn in the Python SDK on the Claude API:

```python
client = anthropic.Anthropic()
response = client.beta.messages.create(
    model="claude-opus-5-6",
    max_tokens=1024,
    cache_control={"type": "ephemeral"},
    system="You translate subtitles. <glossary>...</glossary>",
    messages=[{"role": "user", "content": "Translate scene 1."}],
    diagnostics={"previous_message_id": None},
)
```